A museum kiosk has a long system prompt, and visitors arrive about every 8 minutes. Each one triggers a full rewrite of the stored prompt, so the developer sends dummy questions in between and discards the replies.

A request with `max_tokens: 0` refreshes the 5-minute prompt cache without generating anything. Anthropic measured it three times each on Claude Fable 5.1, Claude Opus 5.5, Claude Sonnet 5.5, and Claude Haiku 5.5, with a 10,000-token system prompt. Sent 4 minutes after the cache write, it returned no output, read the whole entry, and wrote nothing. A request at 8 minutes still read the whole entry. Without the refresh, the 8-minute request read nothing and wrote the prefix again, all 12 times.

On those models, the kiosk can send its cached system prompt with this setting at the 4-minute mark:

```json
"max_tokens": 0
```